`write:plugins` does not include read access to the Plugins API for Claude Enterprise organizations. The scope covers `POST` and `DELETE` endpoints only, so a key holding it alone cannot call the `GET` endpoints. Because one Enterprise Admin API key can carry several scopes, an integration that uploads a plugin and then reads it back is given `read:plugins` together with `write:plugins`.